**Can I set `rubric` to a plain markdown string on `user.define_outcome`, or does Claude Managed Agents want something else?**

It takes an object, and the object's `type` says where the markdown comes from. The rubric is the scoring document that a grader uses to evaluate the agent's work in an outcome (beta). To send it inline, use `"text"` and put the markdown in `content`:

```python
"rubric": {"type": "text", "content": "- The CSV contains a price column with numeric values"}
```

To point at an uploaded file, use `"file"` and put the Files API ID in `file_id`:

```python
"rubric": {"type": "file", "file_id": "file_01..."}
```

Those fragments are Python dictionary entries for the event. Choose the Files API upload when you want to reuse one rubric across sessions.